# Streaming a Managed Agents session's events on the Claude API

A session in Claude Managed Agents produces events as it runs, including user messages, custom tool calls from the agent and status changes. The Stream Events endpoint, part of the Managed Agents beta API, lets a client receive them as server-sent events.

The request is a GET. The session's id goes in the URL path, so on the Claude API the address is `https://api.anthropic.com/v1/sessions/$SESSION_ID/events/stream`. With curl, the complete call is:

```bash
curl https://api.anthropic.com/v1/sessions/$SESSION_ID/events/stream \
    -H 'anthropic-version: 2026-10-21' \
    -H 'anthropic-beta: managed-agents-2026-04-01' \
    -H "Authorization: Bearer $ANTHROPIC_API_KEY"
```

Two shell variables need values before the command runs: `SESSION_ID` names the session to follow, and `ANTHROPIC_API_KEY` holds the API key.

The stream carries many kinds of event. One example of an event in a 200 response is a message from the user:

```json
{
  "id": "sevt_011CZkZGPp1iBcp4kaQSihUm",
  "content": [
    {
      "text": "Where is my order #1234?",
      "type": "text"
    }
  ],
  "type": "user.message",
  "processed_at": "2026-03-15T10:00:00Z"
}
```

Four fields appear in this example. The `id` begins with `sevt_`. The top-level `type` is `"user.message"`, which marks the event as a user message in the session conversation. The words themselves sit in `content`, which is an array of blocks; here it holds one block whose own `type` is `"text"`. The last field, `processed_at`, is a timestamp.